Lists, durations, and integers each have a fixed format in self-hosted Claude Managed Agents server settings. A list is written as a YAML list in the settings file and as a comma-separated string in an environment variable. A duration pairs a number with a unit, as in `30s`, `5m`, or `1h`. An integer consists of plain digits, and it may not have a sign, a leading zero, or an underscore.